**Reading dotted names such as `upstream.tls.ca_file`**

`upstream.tls.ca_file` and similar names in Claude Enterprise MCP tunnel proxy settings describe nested keys, with each dot marking one level. `upstream.tls.include_system_cas` set to `true` is therefore written as:

```yaml
upstream:
  tls:
    include_system_cas: true
```

These settings sit under `gateway.config` in chart values, or in `config/mcp-proxy.yaml` on Docker Compose. If an `upstream` key is already there, add to it. All routes share the proxy settings, so retain whatever the other MCP servers depend on.